Several developers have told Amara, an Owner of an organization with the unified HIPAA configuration applied, that Claude Code cloud sessions in their own environments can't download anything. She needs to know where to open access for them.

For sessions in **Default** and in members' other personal environments, she goes to **Organization settings > Capabilities** (claude.ai/admin-settings/capabilities), turns on the **Allow network egress** toggle, and accepts the notice if one appears.

Two effects deserve her attention. The setting reaches beyond Claude Code, because code execution in chat and Cowork can also reach the domains she allows under it. And values saved earlier apply again as soon as the toggle is on, so she checks the **Domain allowlist** and **Additional allowed domains** rows right away and changes any values she no longer wants. Shared environments don't get these domains and need their own procedure.